**Q: We self-host the environment for our Claude Managed Agents. Must I build a host allowlist now so web search and fetch keep working?**

Not on account of the October 7, 2026 networking change. That change applied `allowed_hosts` to the `web_search` and `web_fetch` tools only in cloud environments with `limited` networking. Self-hosted environments do not limit these tools, and neither does `unrestricted` networking.

The list starts to matter if you move a workload to a cloud environment set to `limited`. There, `web_fetch` returns a `url_not_allowed` error result for a host that `allowed_hosts` doesn't match, and `web_search` omits results from such hosts.